A single round of groundwork, made up of accepting terms, connecting a bucket and creating workspaces, serves every route that a company reselling Claude in its product can take afterward. The routes then split three ways: the company keeps the key and bucket and its end users prompt freely with open-ended output (promptable), the company keeps them and its product is non-promptable, or the customer keeps them. These are the three paths of Enterprise Frontier Safeguards (EFS) for customer traffic, a beta feature that stores safety data in a bucket held by the company or its customer.